Detecting, triaging and investigating threats without first ingesting security data or pulling it into one central place is the design behind Vega's agentic cyber defense platform. The data stays where it lives, and the loop operates on it there. Optimization completes the cycle as the fourth stage after detection, triage and investigation. For the reasoning behind this loop, Vega uses Claude.